**One line per request, in the creating request's API version**

Because each line of a Claude batch results file is a complete JSON object on its own, lines can be handled individually. A line carries `custom_id` plus a `result` object, which states a `type` and, for `succeeded`, includes the entire `message`. The results follow whichever API version was used by the request that created the batch. The Message Batches API delivers this line-per-request layout in `.jsonl` format.